Two colleagues at an agricultural advisory startup disagree. One insists their crop-report app, which lets farm cooperatives connect their own organizations and cover their own Claude usage, will go live without Anthropic looking at it. The other points to the prepaid credits the company bought last month.

The disagreement turns on a definition in Linked billing, a beta feature of Claude Platform OAuth. An app skips review only when the owning organization has invoiced billing, which means two things: Anthropic invoices the organization for its API usage, and the organization doesn't buy prepaid credits. A startup that buys prepaid credits doesn't match that definition, so its app follows the standard path: prove the domain, publish the app, and let Anthropic review it. While that happens, the OAuth apps page in the Claude Console shows the status **In review**.